**An artifact link from my Claude data export won't open. What does it need, and how do I get a copy I can keep?**

Two conditions have to hold. You must be signed in with an active Claude account that has access to the artifact, and the artifact must still be available. If it's no longer available, the link won't open.

Because the export lists artifacts as links without their text or files, getting your own copy is a separate step. Open the artifact, then export or download it, if that option is available for it. Be aware that the downloaded or exported copy may not include the artifact's saved data.